**We finished setting up Claude Models on Google Cloud (Anthropic managed). I figured I'd log in to the Claude Console with my email address, but that doesn't get me into our organization. What am I missing?**

Email sign-in isn't available for the Anthropic organization that comes with Claude Models on Google Cloud (Anthropic managed). The way in starts from Google Cloud. Open the Claude page in the Google Cloud console (`https://console.cloud.google.com/agent-platform/claude-platform`), select your project, select **Anthropic managed**, and click **Open Claude Console**. Google Cloud checks your IAM access and then sends your browser to `platform.claude.com`, signed in to the organization. Among the predefined roles, that check requires `roles/claude.admin` on the project.